**Coordinators and updated agent versions on Amazon Bedrock**

The `coordinator` type is the only multiagent type available in Claude Managed Agents on Amazon Bedrock (beta). A coordinator has a list of agents, and its entries can name an agent version. When a listed agent's permission policy is updated, for example to `{"type": "always_ask"}` so that its tool calls wait for approval, the coordinator's new sessions don't receive the change yet. They receive it only after the coordinator itself is updated to name the agent's new version.